`origin` is a field that version 0.2.137 of the Claude Agent SDK for Python added to both `UserMessage` and `ResultMessage`. It shows why a turn was initiated, distinguishing prompts the application submitted (`"human"`) from background-task notifications, scheduled triggers, peer messages and other session-injected turns. The release also exported three types: `MessageOrigin`, `MessageOriginKind` and `TaskNotificationOriginSubkind`. The field is typed as follows:

```python
origin: MessageOrigin | None
```